**My parser was written for plain text replies, and my UI shows users the text between tool calls. What changes on Claude Opus 5.6?**

Two things, if you are migrating from Claude Opus 5, 4.8, 4.7, 4.6, 4.5, or 4.1, Claude Sonnet 5.5, or Claude Sonnet 5.

First, your code must handle thinking blocks in every Claude Opus 5.6 response, and you should budget for their tokens. Thinking counts toward `max_tokens`, so a low limit can cut a long turn short.

Second, request summaries through the `display` setting if you show thinking or the text between tool calls, as your UI does. The Ruby SDK spells it `display_`, and the C# and Go SDKs spell it `Display`.